**`external_storage_id` in `inference_data_privacy`**

`external_storage_id` names the organization's External Storage in an object with `type: "external"`, used by the storage settings inside a Workspace's `inference_data_privacy` (Claude API beta Create Workspace, with `efs-2026-10-01` in `anthropic-beta`). The ID starts with `estrg_`. Through Claude Platform on AWS, storage whose `provider_config.type` is `aws` has its bucket ARN as its ID instead: `arn:<partition>:s3:::<bucket_name>`, where `<partition>` is the partition of the bucket's region.

```json
{"type": "external", "external_storage_id": "estrg_..."}
```